**Consistent memos across a legal team**

A requester should get a consistent first draft regardless of which team member handles the question. In Claude Cowork, this is achieved by finishing one research memo, capturing that run as a reusable skill, and sharing it. The request to Claude can be: "Make what we've done in this task so far into a skill called /research-memo, with my house format, citation style, and jurisdictions built in." The result is a custom skill, here named `/research-memo`.